A product manager wants shared artifacts that came from either chat or Claude Code. Her workaround is downloading everything for the day and deleting rows in a spreadsheet.

The `filter[]` parameter of Get Artifact Activity, the beta Claude API endpoint `GET /v1/organizations/analytics/artifacts`, does this narrowing in the request. Each value has the form `dimension:value`, for example `filter[]=rbac_group_id:{id}`. Repeating the parameter within one dimension means OR, and repeating it across different dimensions means AND. A request can hold at most 100 entries. Her query reads as "(product is `chat` OR `claude_code`) AND `is_shared` is `true`":

```bash
curl -G https://api.anthropic.com/v1/organizations/analytics/artifacts \
    -H "Authorization: Bearer $ANTHROPIC_API_KEY" \
    -d 'date=2026-09-01' \
    -d 'filter[]=product:chat' \
    -d 'filter[]=product:claude_code' \
    -d 'filter[]=is_shared:true'
```

The API key must have the `read:analytics` scope.